**`jest` hangs inside the Bash sandbox**

A test run that stalls or errors out when Claude starts `jest` with Claude Code's Bash sandboxing turned on has a known cause: `watchman` doesn't work with the sandbox that confines Claude's shell commands. Running the tests without `watchman` avoids the problem, which is what this invocation does:

```bash
jest --no-watchman
```